A vineyard's tasting-note generator runs in an automation tool that offers only a generic "HTTP request" step with blank header fields. The owner's nephew has filled in the credential and wonders whether the other fields can stay empty.

They can't. A direct HTTP request that calls Claude through the Claude API needs two more headers every time: `anthropic-version`, which holds an API version such as `2026-10-21`, and `content-type`, set to `application/json`.

```http
POST https://api.anthropic.com/v1/messages
Authorization: Bearer <token>
anthropic-version: 2026-10-21
content-type: application/json
```

The `<token>` is an access token or a Developer API key. If it is a Developer API key scoped to the organization, `anthropic-workspace-id` is required too.

Should the generator later be rewritten with an Anthropic client SDK, the SDK sends the authentication, version and content-type headers itself. The workspace header remains the developer's job.